A genealogy service runs an agent on Claude Managed Agents that traces family lines through digitized records. Some surnames send it down endless branches, so the developer wrote a script that polls spending every few minutes and kills any run that looks too expensive.

The Claude Platform has a feature for this: a session budget, which is a hard dollar cap on one Managed Agents session. The amount is given in cents, so "500" means $5 and a $20 cap is "2000". Setup is documented at platform.claude.com/docs/en/managed-agents/budgets.

Anthropic classes session budgets among the tradeoff levers, the ones that exchange cost for intelligence, so the developer should check that the cap leaves room for a useful family tree. A session budget covers a single session. The backstop for all cost levers is a workspace spend limit.